**I'm rerouting requests to `haiku` from my mod and getting a model error back. Is the alias not allowed?**

Your Claude Code version is the likely cause. Before v2.1.309, an alias such as `haiku` went out exactly as written. If the request fails with a model error, update to Claude Code v2.1.309 or later, or put a full model id in `model`. The rerouting happens in a `turn.step` hook, which fires before each request to the model and must be an async generator. Pass `next` a copy of the event with `model` changed:

```javascript
on('turn.step', async function* ($, e, next) {
  return yield* next({ ...e, model: 'haiku' })
})
```

This version redirects subagents' requests too, so check `e.agentId` if you want to reroute only the main conversation.